How can a chat or agent built on the Claude API keep going after its history outgrows the context window? Previous turns normally accumulate in full, so the window eventually fills. One answer is to have the older portion of the conversation summarized automatically on the server, letting the exchange continue beyond the limit. Claude Platform offers this as server-side compaction. Note that it is in beta and is limited to Claude Mythos Preview and Claude 4.6 and later models.